Jaz Accounting, a Claude marketplace plugin built for accountants, finance teams and the businesses they serve, has tools for working with contacts. The contact tools named in its listing include `list_contacts`, `search_contacts`, `get_contact`, `get_contact_signals`, `create_contact` and `update_contact`. On the plugin's page, this group comes after the account tools and before the invoice tools such as `list_invoices`.